**Plugin root (Claude Code)**

The plugin root is a Claude Code plugin's own directory. When standalone skills, agents, hooks, and MCP configuration are moved into a plugin, their files are placed under this root at set locations:

```text
skills/
agents/
hooks/hooks.json
.mcp.json
```

Skills belong in `skills/`, agents in `agents/`, hook configuration in `hooks/hooks.json`, and MCP server configuration in `.mcp.json`, all relative to the plugin root.